**How much of a subagent's last response was thinking**

To see what share of a subagent's output tokens went to thinking, a Python Agent SDK application reads the `usage` data in the `Agent` tool result, keeping in mind that it describes the final API request only. The count is `thinking_tokens`, nested in `output_tokens_details`, and it may be absent. Python SDK v0.2.136, bundling Claude Code v2.1.228, is the minimum for `output_tokens_details`. A separate `usage` key, `fallback_credit`, has a higher minimum of SDK v0.2.162, bundling Claude Code v2.1.285.

```python
def thinking_tokens(result: dict):
    details = result["usage"].get("output_tokens_details") or {}
    return details.get("thinking_tokens")
```